How is a turn billed when it takes three requests to finish? This situation arises when a long answer from `claude-sonnet-5-6` pauses, is resumed with a token, pauses again and is resumed once more. In a stream, each resuming request also sends the incomplete block again from its start, marking repeated deltas with `replayed` set to `true`. Billing for the requests that together form such a turn is defined by the pricing rules specific to Resumable Messages, the Claude API beta identified by the header `resumption-2026-10-08`.